# Decision guide: which Claude Code setting fits the need?

Five small controls appeared in the Claude Code release notes between June 12 and June 19, 2026. Match the need to the control, then check the version and scope.

| Need | Control | Release |
|---|---|---|
| Keep the claude.ai session link out of commits and PRs | `attribution.sessionUrl` setting | 2.1.183 (June 19, 2026) |
| Let sandboxed commands send Apple Events | `sandbox.allowAppleEvents` setting | 2.1.181 (June 17, 2026) |
| Silence mobile push notifications while at the machine | `CLAUDE_CLIENT_PRESENCE_FILE` environment variable | 2.1.181 (June 17, 2026) |
| Show link badges in the footer row | `footerLinksRegexes` setting | 2.1.176 (June 12, 2026) |
| Fix the language of session titles | `language` setting | title change in 2.1.176 (June 12, 2026) |

**Session links.** Choose `attribution.sessionUrl` if you commit from web or Remote Control sessions, since those are the sessions it covers.

**Apple Events.** `sandbox.allowAppleEvents` applies to macOS and is opt-in, so you must enable it yourself when a sandboxed command needs to send such events.

**Notifications.** The presence control is an environment variable and not a settings key. Its value points at a marker file.

**Footer badges.** `footerLinksRegexes` produces link badges matched by regular expression. It can be configured through user settings or through managed settings.

**Titles.** You may need nothing here. The 2.1.176 release began generating session titles in the language of your conversation, so set `language` only when you want to pin one specific language regardless of what the conversation is written in.